**If I share something Claude helped make, I have to fully vouch for it, right? Sometimes I only want to pass along a quick summary.**

You decide whether you stand behind it. People use AI for many reasons and many use cases, and an AI diligence statement, your disclosure of AI's role in the work, can tell others how to approach what you are sharing. For a summary, you might write:

> I asked Claude to summarize this article. Here's the summary; read it with discernment.

That wording signals how readers should treat the text, and it leaves you the flexibility to choose the level of review for each task you do with AI. Like every aspect of AI Fluency, this one is about putting you in the driver's seat.